**One cURL prototype, a Java backend and a C# desktop client: does the same bash tool JSON work in all three?**

*We want Claude to have shell access everywhere and would like to copy a single snippet.*

The tool is the same, but the Claude API SDKs spell it differently. cURL, Python, TypeScript and Ruby use a plain object:

```json
{"type": "bash_20250124", "name": "bash"}
```

Java uses a builder from the package `com.anthropic.models.messages`:

```java
.addTool(ToolBash20250124.builder().build())
```

C# uses a class from the namespace `Anthropic.Models.Messages`:

```csharp
Tools = [new ToolBash20250124()]
```

None of these forms carries an `input_schema`, since the bash tool's schema is built into the model. Each of your three applications still has to execute the commands that Claude requests and return a `tool_result`.